**What to put in a Zoom Team Chat support request**

Five items belong in a request for help with a Zoom Team Chat app, according to the Zoom plugin's Team Chat troubleshooting guide in anthropics/knowledge-work-plugins. State the app type, which is General App OAuth. Give the error message in full, add a code snippet stripped of credentials, list the steps that reproduce the problem, and contrast expected with actual behavior. Such a request can go to Developer Support at devsupport.zoom.us, to GitHub Issues for zoom/chatbot-nodejs-quickstart, or to the Zoom Developer Forum at devforum.zoom.us.